Kwame writes product descriptions for a furniture shop with an AI prompt. One of his prompts has sample pairs buried in a long paragraph that is hard to edit, and a newer one has no samples at all.

The example management feature Anthropic added to the Anthropic Console on October 14, 2024, covers both. Multi-shot examples, meaning several examples included with a prompt, can be managed in a structured format directly in the Workbench. That makes it easier to add new examples with clear input/output pairs or to edit existing ones to refine response quality. For the prompt without examples, Claude-driven example generation can automatically create synthetic example inputs and draft outputs. Kwame moves his buried pairs into the structured format and generates a starting set for the empty prompt.